# Troubleshooting List Agent Versions after a move to Google Cloud

This entry covers List Agent Versions, the Managed Agents beta endpoint that returns one agent's versions, when a script written for the Claude API is adapted to Google Cloud (Anthropic managed).

**Starting point.** The Claude API form of the call is:

```bash
curl https://api.anthropic.com/v1/agents/$AGENT_ID/versions \
    -H 'anthropic-version: 2026-10-21' \
    -H 'anthropic-beta: managed-agents-2026-04-01' \
    -H "Authorization: Bearer $ANTHROPIC_API_KEY"
```

**Check the URL.** Swapping the host name is not enough. On Google Cloud the path carries the project and the workspace ID, along with `locations/global` and `invoke`, ahead of `/v1/agents/...`.

**Check the token.** The `Authorization` header keeps the Bearer form, but its value comes from `gcloud auth application-default print-access-token`.

**Check the Anthropic headers.** These stay the same. Anthropic's example requests for the Claude API, for Claude Platform on AWS and for Google Cloud (Anthropic managed) each include `anthropic-version: 2026-10-21` together with `anthropic-beta: managed-agents-2026-04-01`.

Compare your command with this one:

```bash
curl https://claude.googleapis.com/v1/projects/$ANTHROPIC_GOOGLE_CLOUD_PROJECT/locations/global/workspaces/$ANTHROPIC_GOOGLE_CLOUD_WORKSPACE_ID/invoke/v1/agents/$AGENT_ID/versions \
    -H 'anthropic-version: 2026-10-21' \
    -H 'anthropic-beta: managed-agents-2026-04-01' \
    -H "Authorization: Bearer $(gcloud auth application-default print-access-token)"
```

**If the call works but versions seem to be missing,** inspect `next_page` in the response. The endpoint is paginated, and a string in that field is an opaque cursor for the following page. Repeat the request with that string as the `page` query parameter. You have reached the end when `next_page` is null.